**Why older versions showed `EACCES` during an update**

Seeing `EACCES` on a background session start while another Claude Code process was still downloading an update was a consequence of a fixed limit: the wait for the npm reinstall ended after ten seconds no matter what. That behavior belonged to Claude Code versions before v2.1.257. An immediate failure with no wait at all was the behavior of still older versions, those before v2.1.246.